The attach step for customer-managed encryption keys (CMEK) on Claude Platform on AWS tests the AWS KMS key while assigning it to a workspace. The test consists of one encrypt call and one decrypt call. For that reason, a problem in the key policy, the document that controls access to the key, surfaces at this point, and you may get a KMS access error.